A `sandbox.filesystem.ask` entry (Claude Code v2.1.354 or later) makes sandboxed commands wait for approval of a path, and the location of the entry decides what the approval grants. From user settings, managed settings or `--settings`, it grants reads, plus writes as with `allowWrite`. From project or local settings, it grants the access that commands would have without the entry. Anything blocked by `denyRead` and `denyWrite` entries, or by `Read` and `Edit` deny rules, remains blocked after you approve.